Getting an agent working in Claude Managed Agents (beta) ordinarily takes two calls: one that creates the session (the agent instance in its environment) and a second that sends a user event. A developer who wants a single call can supply the opening events at creation time. The parameter for this is `initial_events`, which appears as `InitialEvents` in the C# and Go SDKs and as `initialEvents` in the Java and PHP SDKs.